**An old notebook I inherited crashes with `AttributeError: 'Beta' object has no attribute 'prompt_caching'`. Did Anthropic drop prompt caching from the Python SDK?**

Prompt caching is still there, and the notebook is using an outdated path to reach it. This `AttributeError` typically shows up after you upgrade the SDK or when the code follows an outdated example. The line that triggers it looks like this:

```python
client.beta.prompt_caching.messages.create(**params)
```

Caching is available on `client.messages`, without the beta prefix, so the correct call is:

```python
client.messages.create(**params)
```

The Messages API still needs you to opt in. Make sure `params` carries `cache_control`, either at the top level as `{"type": "ephemeral"}` or on individual content blocks.